Claude Fable 5.1 improved on Claude Fable 5's score by 32% on Jane Street's internal agentic coding evaluation, according to Anthropic's case study on the trading firm. This was the harder evaluation that Jane Street built after models outgrew its earlier internal tests, which graded an agent's work against work the firm's own engineers had already done.